`claude auth logout` is the fix when Claude Code's organization sign-in prints `Claude Code still uses the gateway at`. That message means sessions are staying on a Claude apps gateway and the Enterprise Admin Console settings aren't applied. The developer runs the command in their terminal, then signs in to the organization again:

```
claude auth logout
```

One step may come before it. If the developer's own settings set `forceLoginMethod` to `gateway`, they first remove that key along with `forceLoginGatewayUrl`.